**Comparing old and new models at an equal level**

To evaluate Claude Opus 4.8 against Claude Opus 5.6 at the same effort level, leaving effort unset won't do: the first runs at `high` and the second at `medium`. The same gap exists for Claude Opus 5, 4.7, 4.6, 4.5, Claude Sonnet 5.5 and Claude Sonnet 5. Trying several levels on Claude Opus 5.6 is an option too. To match the earlier level, add this to the Messages API request, which sets `output_config.effort` (`outputConfig.effort` in Java and PHP, `OutputConfig.Effort` in C# and Go):

```json
{ "output_config": { "effort": "high" } }
```